**Download Plugin Version Archive**

Download Plugin Version Archive is the endpoint in the Claude platform's beta organization Plugins API that returns the `.zip` archive of one Plugin version, exactly as stored:

```
GET /v1/organizations/plugins/{plugin_id}/versions/{version}/content
```

The path identifies both the Plugin and the version. Downloads of Plugins that come from members' personal plugin marketplaces can be recorded on the Compliance API activity feed.